`grade` and `meta` are the places on a `results.jsonl` row where a Claude eval runner stores the failure class of a graded outcome, such as a refusal. A failure class names why an attempt failed. Harness failures are treated differently and can be written to an errors sidecar file. They must stay out of the `(case, rep)` slot, the key for one repetition of one case, in `results.jsonl`, since resume skips any slot that is filled and the case would never run again.